A short script can show what the Anthropic Python SDK traces by sending "Hello, Claude" to `claude-opus-5-6` and printing the OpenTelemetry spans on the console. Create a provider, add a span processor, and register the provider before the request.

```python
from anthropic import Anthropic
from opentelemetry import trace
from opentelemetry.sdk.trace import TracerProvider
from opentelemetry.sdk.trace.export import ConsoleSpanExporter, SimpleSpanProcessor

provider = TracerProvider()
exporter = ConsoleSpanExporter()
provider.add_span_processor(SimpleSpanProcessor(exporter))
trace.set_tracer_provider(provider)

client = Anthropic()
message = client.messages.create(
    model="claude-opus-5-6",
    max_tokens=1024,
    messages=[{"role": "user", "content": "Hello, Claude"}],
)
```

The console output comes from `ConsoleSpanExporter`, wrapped in a `SimpleSpanProcessor`.